**De-duplication and timestamps in `reg-feed-watcher`**

The `reg-feed-watcher` skill in anthropics/claude-for-legal gives Claude two housekeeping instructions for a feed pull. The first is to de-duplicate across its feed tiers, because the same document may appear in multiple sources, and to prefer the richest source for the enriched output. The second is to record the check timestamp after pulling, so that the next scheduled run pulls from that point forward.